On Tuesday, file sharing between Claude and a logistics company's connector stopped for every customer. Hannah, the on-call engineer, traced it to one old server instance that had answered `server/discover` with error `-32601`. She replaced it, yet transfers stayed off.

That delay is expected with Claude's file transfers, the experimental MCP extension `io.modelcontextprotocol/files`, which a server advertises in its `server/discover` response. Two failures there don't stop transfers for other accounts: error `-32022`, used for accounts that don't have MCP revision 2026-07-28, and a `401` for a missing or expired token. If any instance responds with another error, such as `-32601`, Claude can stop using the extension with that server, even for other accounts, for about a day after the last error. Hannah should make sure that every instance answers `server/discover` the same way, since a new error restarts that period.